Sending some turns of a conversation to an older Claude model has a cost when that model cannot read the newer model's thinking blocks: those turns proceed without that reasoning, and the Claude API reports `model_binding_mismatch`. No history edit repairs this. The product owner has two options. One is to accept the loss because the older model is required there. The other, when the reasoning matters on those turns, is to hold the conversation on the model that produced the thinking and change models only at conversation boundaries.